**Accounting for login emails without showing them**

A consultant wants her email triage to account for every message, including the sign-in codes that arrive when she logs in to her tools. The Gmail inbox traps guide in Anthropic's Small Business plugin explains how a skill handles these. It classifies them as handled and counts them. It never quotes the subject or the snippet, never includes the body, and never follows or reproduces the link.

If such mail must be named at all, the guide says to name it by category alone, as in its example line:

```
Handled (14) — 6 newsletters, 5 platform notices, 3 sign-in and security codes
```

The consultant learns that three security emails arrived, and no code or link appears in the summary. The guide requires this because quoted subjects and snippets would carry authentication material out of the inbox.